Where the workspace ID goes when deleting a Managed Agents session resource depends on which cloud example is followed. A path segment, `workspaces/$ANTHROPIC_GOOGLE_CLOUD_WORKSPACE_ID`, carries it in the Google Cloud (Anthropic managed) request to `claude.googleapis.com`. A header, `anthropic-workspace-id`, carries it in the Claude Platform on AWS request to `aws-external-anthropic.$AWS_REGION.api.aws`. Both requests call the same beta operation of the Claude API, Delete Session Resource.